`--transform-error` applies a GJSON path to an error response in the Anthropic CLI (`ant`), and its companion `--format-error` chooses the output format for that error. They mirror `--transform` and `--format`, differing only in acting on error responses from the Claude API. With `ant` 2.7.0 or later, `-r` (`--raw-output`) also removes the quotes from a string selected by `--transform-error`.

```sh
ant beta:agents retrieve --agent-id agent_01... --format json --format-error yaml
```